**`prompt` and `tags`**

`prompt` carries the full prompt text of an eval case, and the report displays it. `tags` is an ordered list, with `tags[0]` acting as the primary grouping key. Both are keys on a `results.jsonl` row, the per-case, per-repetition record in the `/claude-api hillclimb` workflow for improving a Claude-powered app.

```json
{ "prompt_id": "case_17", "rep": 0, "prompt": "...full prompt text...",
  "tags": ["topic-a", "hard"] }
```

Here the case's primary group is `topic-a`.